A birdwatching app wants a job card that appears when an agent begins classifying a season of sightings and closes when it finishes. In Claude Managed Agents (beta), such a job is a workflow run, the execution of a program the agent wrote to run many agents, and two events on the session's stream mark its edges.

`workflow_run.created` comes first. It supplies the `workflow_run_id` (prefixed `wrun_`), a `name` and `description` for the card, and a `phases` array whose entries have a `wrph_` ID, a name, and a description that can be `null`.

The last event says how the run ended:

```json
{
  "type": "workflow_run.status_ended",
  "id": "sevt_01ghi...",
  "workflow_run_id": "wrun_01J8XkN5uT3vHpLqRfWdY2",
  "result": { "type": "completed" },
  "processed_at": "2026-10-09T14:09:12Z"
}
```

The app closes the card with the matching `workflow_run_id`. A `completed` result means the workflow finished running; it doesn't say whether the work passed.